**Which Claude plugin has get_referral_script?**

Three tool names appear together on one plugin page in the Claude marketplace: `get_referral_script`, `get_models` and `get_model_positions`. Those three make up the whole tool list shown for that plugin. Anyone who comes across one of these identifiers and wants to know where it belongs can trace it to Invesco's plugin for Claude, which is called Invesco for Advisors.